An industrial designer named Lukas asks his chat assistant to show him the latest bracket model from his studio's parts library. He gets a paragraph describing its shape. He wants to turn the part over and look at the underside, so he leaves the chat and hunts for the file in another program.

Text descriptions fall short for rich media, and MCP Apps cover this case. An MCP App is an interactive HTML interface that a Model Context Protocol (MCP) server returns and the chat host renders in place. It embeds the actual viewer directly in the conversation, so Lukas can pan, zoom and rotate without switching windows. The same approach works when someone asks to review a PDF or preview generated images.

The studio's MCP server has to supply the viewer as a UI resource, and Lukas needs a host that supports MCP Apps, because support varies by client.